SDK error codes let a Claude API developer handle a single cause of an error and skip parsing the response body. Anthropic added them on November 4, 2026. With that release, each API error carried three things: the API's error code, its message, and its details. Every error code had its own exception class, except in Go, where each code was a constant. Developers had to update to the latest version of the SDK to use them.